Suppose a company has three Claude organizations linked under one parent organization and wants to tag claude.ai projects in all three through the beta project tag endpoints. A single key doesn't cover the whole job. The requests need three keys, because every linked organization requires its own Admin API key.